Each skill in Anthropic's `mcp-server-dev` plugin (`build-mcp-server`, `build-mcp-app` and `build-mcpb`) ships reference files holding material that does not fit in its main instructions. Taken across the three skills, these files cover auth flows (DCR/CIMD), tool-description writing, widget templates, manifest schemas and security hardening for MCP servers.